`GET /v1/compliance/organizations/{org_uuid}/user_preferences` is a beta endpoint of the Claude Compliance API. It lists the personal preferences of an organization's members, and its title in the API reference is "List organization members' personal preferences". The path parameter `{org_uuid}` selects the organization.

```
GET /v1/compliance/organizations/{org_uuid}/user_preferences
```